# Worked example: two tasks in one Claude Code terminal

Priya begins the morning with a refactor that touches many files. She works with Opus, the model to start with in Claude Code for most coding and other complex, multi-step work.

By late morning the conversation is long. She wants it summarized without losing the material she still relies on, so she tells Claude what to preserve:

```text
/compact Focus on code samples and API usage
```

Test results matter throughout this project, so she also adds compaction guidance to the CLAUDE.md file at the project root:

```markdown
# Compact instructions

When you are using compact, please focus on test output and code changes
```

After lunch a teammate asks her to fix some wording in an unrelated README. The refactor history is stale context for that job and would waste tokens on every message that follows. She clears it, giving the session she is leaving a name, which the terminal allows:

```text
/clear payments-refactor
```

The README fix is light and well scoped, which makes it a fit for Sonnet, a model that costs less than Opus. Priya knows that switching with `/model` in the terminal also saves the choice as her default, and she wants Opus to stay the default. She opens the `/model` picker and presses `s`, which switches to Sonnet for this session only.

Once the README is done, she runs `/resume` to return to the `payments-refactor` session.